**Q: Our Claude Desktop settings come from a Claude apps gateway with several replicas. Anything to do before I add the sensitivity label block list?**

Upgrade first. Every gateway replica must run Claude Code v2.1.321 or later before you add `sensitivityLabels`, the field that lists the Microsoft Purview labels the local Microsoft 365 connector blocks. An earlier gateway won't start if the field is there, so upgrading only some replicas isn't enough.

Two details matter in the gateway's policy as well. Write `managedMcpServers` as a YAML list, not as one quoted string. If more than one policy has a Microsoft 365 entry, add the labels to each of them.